**Is the whole conversation rewritten to cache on every turn?**

*If so, I'd pay the write price on the full history each time, which sounds awful for long support threads.*

No. With Claude's automatic caching (a top-level `cache_control` field), only the first request writes everything. Later requests read the earlier content from cache and write just the new part:

1. Request 1 holds System, User(1), Asst(1) and User(2). All of it is written.
2. Request 2 reads System through User(2), then writes Asst(2) and User(3).
3. Request 3 reads System through User(3), then writes Asst(3) and User(4).

The cache breakpoint advances to the last cacheable block of each request on its own, so your code never updates a marker. Amazon Bedrock (`bedrock-runtime`) doesn't offer automatic caching and needs explicit breakpoints.